**What kinds of GitHub activity can kick off one of my Claude Code routines?**

Routines are now called cloud scheduled tasks: saved Claude Code configurations (a prompt, repositories and connectors) that run automatically in the cloud. They are in research preview and available on Pro, Max, Ultra, Team and Enterprise plans.

A GitHub trigger on such a task can listen to events in three categories: Pull request, Release and Issue. Inside a category you have two choices. You can select one specific action, such as `pull_request.opened`, so the task starts only for newly opened pull requests, or you can react to all actions in that category. Either way, the Claude GitHub App must be installed on the repository you subscribe to.